**Requests arrive with no token**

Yusuf runs a gateway in front of his museum's collections database. When a curator asks Claude in Slack to look up an object, the gateway logs show a request that carries no identity token.

The explanation lies in how Claude Tag's Federated agent access routes traffic. When a request from Claude's sandbox needs one of your systems, Agent Proxy, the component that forwards Claude's requests, matches it by destination to a federated connection that applies to the channel. Yusuf has two things to check:

- **Is the system connected and applied?** Until an admin connects it under **Federated agent access** and applies the connection to the curators' channel, nothing matches and no token is issued.
- **Does an allowed domain cover the same host?** If one does, the request can go out with no token.